**Q: I was reading the Model Context Protocol spec, revision 2026-07-28, and several things are marked "Deprecated." Does that mean they're gone already?**

No. In revision 2026-07-28 of the Model Context Protocol (MCP) specification, a feature in the Deprecated state was still part of the specification. The label meant that the feature was scheduled for removal under MCP's feature lifecycle and deprecation policy. If you are starting a new client or server, you should not adopt anything carrying that label. To check whether a particular feature is affected, look at the deprecated features registry, which tracks every feature currently in the Deprecated state.